Porting an organization management script from one Anthropic SDK language to another changes how the Claude Platform Admin API endpoints are reached. Java and Rust call a method, `client.organization()`. C# and Go capitalize the name as `client.Organization`, and PHP writes `$client->organization`. All of these are language-specific spellings of one namespace, `client.organization`, which is the form used in Python. On the command line, the `ant` CLI groups the same endpoints under `ant organization`.